**Q: I heard Pressmaster cut content production time by more than 90 percent using Claude. Is that figure right?**

Yes, that is the figure in Anthropic's Pressmaster case study, which reports a 90%+ reduction in content production time. Pressmaster is a startup that turns the thinking of founders and executives into thought leadership content. With Claude, it compressed a workflow that traditionally took one to three weeks into a 10-minute interview session. That session yields long-form pieces plus native content for multiple channels, the same set of outputs a traditional engagement used to deliver. Raoul Plickat, Pressmaster's CEO and co-founder, put the time reduction at well over 90 percent.